# Worked Example: Reading the Object That Update User Profile Returns

The Claude API answers a successful `POST /v1/user_profiles/{user_profile_id}` with a `UserProfile` object. The object describes an entity that the platform serves through the API, such as an end-user of its product or a company that it resells Claude access to. Here is the example 200 response with its `programs` field omitted for length:

```json
{
  "id": "uprof_011CZkZCu8hGbp5mYRQgUmz9",
  "access_type": "application",
  "created_at": "2026-03-15T10:00:00Z",
  "enforcement_actions": [],
  "enforcement_status": "unrestricted",
  "external_user_details": {
    "account_status": "active",
    "country": "US",
    "email_hash": null,
    "entity_type": "business",
    "name_hash": null,
    "onboarded_at": "2024-11-02T08:15:00Z",
    "reference_id": "user_12345"
  },
  "metadata": {},
  "name": "Example User",
  "type": "user_profile",
  "updated_at": "2026-03-15T10:00:00Z"
}
```

Start with `type`, which reads `"user_profile"`. Besides it, the top level holds `id`, `access_type`, the timestamps `created_at` and `updated_at`, the pair `enforcement_actions` and `enforcement_status`, then `external_user_details`, `metadata`, `name` and `programs`.

The nested `external_user_details` object contains details about the entity as the platform states them. Seven fields appear in the example: `account_status`, `country`, `email_hash`, `entity_type`, `name_hash`, `onboarded_at` and `reference_id`. This profile is an active US business, and its two hash fields are `null`.

Two identifiers are visible, and attribution uses `id`. To attribute a Messages, Message Batches or token counting request to this entity, send `uprof_011CZkZCu8hGbp5mYRQgUmz9` in the `anthropic-user-profile-id` header. The `reference_id` value, `user_12345`, is one of the platform-stated details.